Following an older video, Mei launched the browser tool for testing her Python MCP server and went looking for a button on the left side to start the server. It isn't there, and she suspects a broken install.

Nothing is broken. She is using the MCP Inspector from the Python MCP SDK, and `mcp dev mcp_server.py` now opens version 2 of it (Node.js 22.19 or later is required). The way to connect changed between versions. In version 1, which the pictures and video of the Claude Academy course "Building with the Claude API" show, a developer clicked "Connect" on the left side to start the MCP server. In version 2, the server appears as a card, and Mei starts and connects to it by turning on the switch on that card.